**Q: Why are the entries `/revise-claude-md` drafts supposed to be so short? Is there a set format?**

They are short because CLAUDE.md, the project memory file, becomes part of the prompt. The `/revise-claude-md` command in the claude-md-management plugin, from Anthropic's claude-plugins-official repository, states the reason directly: "CLAUDE.md is part of the prompt, so brevity matters." Its drafting step tells Claude to keep additions concise, at one line per concept.

There is a set format. Each addition pairs a command or pattern with a brief description, separated by a hyphen:

`<command or pattern>` - `<brief description>`

Under this rule, two separate concepts learned in a session take two separate lines.